To cut down on token requests, the developer of a carpooling service wants her identity provider to mint one long-lasting signed token that the server presents whenever riders log in with Claude accounts.

In signing in with Claude (beta), that token is a client assertion, a JWT that proves a request to `auth.claude.com` comes from the app's back end. It is meant to be short-lived, because anyone who intercepts a client assertion can use it until it expires. The longer it lasts, the longer a stolen copy works.

She should keep the lifetime short and within the issuer's maximum lifetime, which is 1 hour by default. The issuer is the identity provider selected on the app's **Client authentication** tab in the Claude Console, such as AWS, Google Cloud, or Kubernetes.